A Primary Owner on a Claude Team or Enterprise plan who searches their personal settings for the "Export data" button won't find it, as that button isn't shown to Primary Owners. Their option is to export the entire organization's data instead, which they do by going to Organization settings and opening Data and privacy.